**Q: My skill drafts a job post that the owner has to paste into another site. How should a Small Business plugin page present text like that?**

Use the copy block, `.copy-block`, from the artifact style guide of Anthropic's Small Business plugin. It is meant for text the owner will paste elsewhere, such as an SEO fix, an email draft or a job post. The markup is a button followed by the text:

```html
<div class="copy-block">
  <button class="copy-btn" onclick="copyBlock(this)">Copy</button>
  <pre>Add this to your homepage title tag: "Ridgeline Mechanical — Same-Day HVAC Repair, Denver Metro"</pre>
</div>
```

The button copies via the Clipboard API and has a manual-select fallback in case the sandbox blocks that API. The guide warns you to test this rather than assume it always works.